Claude still answers questions about a printing shop's job tickets, so nothing looks urgent. Yet when the Owner tries to create a credential for a second server, claude.ai shows **Creating tunnel tokens is turned off for this organization**.

MCP tunnels in Claude Enterprise use connect tokens and setup tokens, and both follow the organization's setting for allowing new API keys. With that setting off, neither kind can be created. The running install is unaffected for now, because existing tokens keep working until they expire.

The fix is to ask the Anthropic account team how to allow new API keys. Timing matters here: make the request before a connect token expires, since the Owner can't create its replacement while the setting is off.